A volunteer who answers a hunger hotline dreads giving out hours from an old listing, because a grandmother might ride two buses to a pantry that closed at noon. Mid-Ohio Food Collective planned a feature aimed at that gap and called it agentic verification. As Anthropic's case study of the organization describes it, this is a use of the Claude Developer Platform in which Claude confirms pantry hours directly with agencies, the partner organizations that run pantries. The purpose is that a family is never sent to a closed door. The case study presented agentic verification as the next step after the Food Collective's FreshTrak mobile app, which lets people find open pantries near them. It was planned work at the time, and the case study did not describe it as shipped.